The final report closes every job that Claude runs in a Claude Code background session, such as one started with `claude --bg` or dispatched from agent view (research preview). Whatever the task was, the report says what Claude did and where the work is. The location it gives is a path, a branch, a pull request, or the answer itself.